# Three hops in console sign-in for Claude for Microsoft 365

A member who signs in to the Claude for Microsoft 365 add-in through the Enterprise Admin Console depends on three network destinations. The browser talks to claude.ai for the account sign-in, the add-in fetches the organization's settings from Anthropic, and prompts go to the organization's own gateway or cloud provider. Each has its own error message, so the text on screen tells an admin where to look.

The first hop includes a browser check on claude.ai. When that check can't complete, the browser reports "We couldn't verify your browser". The remedy is a network rule that allows `hcaptcha.com` and `*.hcaptcha.com`.

The second hop is the settings request to `api.anthropic.com`. Its failure appears inside the add-in as "Couldn't load your organization's settings". The member selects "Try again" first. If the message persists, three controls deserve a look: the network must allow `api.anthropic.com`, an IP allowlist for Claude, if one is used, must include the address that the member connects from, and tenant restrictions, if used, must list the organization's ID. That ID is the "Value" under "Desktop sign-in" on the Connection page.

The third hop is the provider. "Connection failed" at sign-in shows that the settings did load and that the connection to the provider is what broke. The member selects "Copy error details" and sends the text to the admin. For a gateway, the admin also checks CORS, the browser rule under which the gateway must allow requests from `https://pivot.claude.ai`, including the `authorization` header. To try a different credential, the member selects "Go back".